**Signing the AWS call with curl**

Fatima has an AWS access key ID, a secret key and a session token in her shell. She wants to read a flagged Claude message and was about to write request-signing code by hand.

curl can do the signing. On Claude Platform on AWS, Get Review Item (the beta Compliance API endpoint that returns a message Anthropic flagged for her organization to review) authenticates with AWS SigV4, the AWS request-signing scheme. Three pieces handle it: `--aws-sigv4` names the region and `aws-external-anthropic`, `--user` supplies the key pair, and the `x-amz-security-token` header carries the session token.

```bash
curl https://aws-external-anthropic.$AWS_REGION.api.aws/v1/compliance/review/items/$ITEM_ID \
    -H 'anthropic-version: 2026-10-21' \
    --aws-sigv4 "aws:amz:$AWS_REGION:aws-external-anthropic" \
    --user "$AWS_ACCESS_KEY_ID:$AWS_SECRET_ACCESS_KEY" \
    -H "x-amz-security-token: $AWS_SESSION_TOKEN" \
    -H "anthropic-workspace-id: $ANTHROPIC_AWS_WORKSPACE_ID"
```

The same `$AWS_REGION` value appears in both the host and the signing string.